What fine-grained tool streaming shortens is the time to the first fragment of a large tool parameter. This Claude API feature, aimed at latency-sensitive applications, passes a tool's input to the client while Claude is still generating it, so a document or a block of code starts arriving earlier. The gain comes from removing a step: the API does not buffer the input and does not validate it. As a result, what the client receives is not guaranteed to be valid JSON.